**Some Claude Managed Agents grants reach our token endpoint without `nickname`, `scope` or `aud_tenant`. Malformed?**

No. Those three claims of a workload authorization grant (beta, available by request) are set by the customer, not by Anthropic, and each can be missing. `nickname` is the agent's name, cut to 64 characters, and might be absent; don't use it for authorization. `scope` is the scope configured on the customer's credential, if there is one. `aud_tenant` is your own identifier for the customer's account, such as `acme-prod`, and appears if the credential includes it. One caution applies: if your server uses `aud_tenant`, reject a grant that lacks it, and check that the account belongs to the customer that `iss` identifies.